The **Scheduled tasks** setting sits in claude.ai under **Organization settings**, on the Capabilities settings page, in the **Remote sessions** section. A Claude Enterprise owner who turns it off stops new cloud scheduled task runs for every member, although scheduled tasks belonging to Claude in Slack can keep running. To stop new runs for just one user, remove the user from the organization or take away any custom roles that give them the scheduled tasks permission.